Dozens of data-validation classes in a freight-quote parser were written years ago against the first major version of their library. The team lead has postponed upgrading the Claude client because he assumes it would force a rewrite of all those classes in the same sprint.

No such rewrite is tied to the upgrade. The `anthropic` Python SDK 1.x continues to support both Pydantic v1 and Pydantic v2, so the parser's Pydantic v1 classes can stay as they are, and a sibling project on Pydantic v2 can upgrade just as well.

The environment work for 1.x lies elsewhere. Python must be 3.10 or newer, the requirement becomes something like `anthropic>=1,<2` in the project's pin style, and the lockfile is regenerated. The SDK's HTTP layer also moved from `httpx` to its fork `httpx2`, which a project declares if it imports that library directly.